Two people who speak different languages can hold a conversation over a single shared phone while Claude translates aloud for each of them. Anthropic introduced this capability in beta on December 17, 2026, in a Claude changelog entry titled "Claude can now translate conversations out loud." It is categorized as a Voice feature for the individual account type, and its name is live translation.